**A federation rule scoped to `flagged_messages:read`**

A federation rule with the `flagged_messages:read` scope gives a workload, through Workload Identity Federation, an access token for reading the flagged messages in a Safety Case. This is the workload route on Claude Platform for the Safety Cases API, a beta part of the Compliance API. You create the rule in the Claude Console. Two conditions go with it: match the rule to one exact workload identity, and make sure the rule's service account has the admin role.